# How to add a Workspace member with curl (Claude API, beta)

These steps use Create Workspace Member, the beta organization endpoint of the Claude API that adds a user to a Workspace with a chosen role through `POST /v1/organizations/workspaces/{workspace_id}/members`.

1. Set two shell variables. `WORKSPACE_ID` holds the ID of the Workspace, and `ANTHROPIC_API_KEY` holds your key.
2. Find the ID of the user to add and pick a role. This example uses `workspace_admin`.
3. Send the request:

```bash
curl https://api.anthropic.com/v1/organizations/workspaces/$WORKSPACE_ID/members \
    -H 'Content-Type: application/json' \
    -H 'anthropic-version: 2026-10-21' \
    -H "Authorization: Bearer $ANTHROPIC_API_KEY" \
    -d '{
          "user_id": "user_01WxYzAbCdEfGhJkMnPqRsTu",
          "workspace_role": "workspace_admin"
        }'
```

Three headers go out with the call. `Content-Type` declares a JSON body, and `Authorization` carries the key as a Bearer token. The `anthropic-version` header is an optional string for this endpoint, and the command above sets it to `2026-10-21`.

4. Read the result. Success comes back as HTTP 200 with a body such as this one:

```json
{
  "type": "workspace_member",
  "user_id": "user_01WxYzAbCdEfGhJkMnPqRsTu",
  "workspace_id": "wrkspc_01AbCdEfGhJkLmNpQrStUvWx",
  "workspace_role": "workspace_admin"
}
```

To confirm the outcome, compare `user_id` and `workspace_role` with what you sent, and compare `workspace_id` with the value in your URL. In this sample the two kinds of ID are easy to tell apart, because the user's begins with `user_` and the Workspace's begins with `wrkspc_`.